A survey-analysis startup is registering its older customers with Anthropic. Many rows in its database have gaps, and the import script fills each empty column with a stand-in value, on the theory that someone can blank them out afterward.

That cleanup isn't possible. The records are Claude Platform user profiles, which attribute API traffic to individual end customers, and a value in `external_user_details` can be replaced later but never cleared. A placeholder would remain until a real value overwrote it.

The script should omit anything it doesn't know. With the Python SDK, a customer whose country is missing is created with only the known field:

```python
client = anthropic.Anthropic()

profile = client.user_profiles.create(
    external_user_details={"reference_id": "cust-8f2a1c"},
)
```

Fields that aren't sent, such as `country` here, come back as `null` in the response.